**Registering a server that lives at a URL**

Some MCP (Model Context Protocol) servers, which give Claude Code additional tools, are hosted services reached by URL, with no local process to launch. To register one, work at your shell prompt, outside any running `claude` session, and tell Claude Code the transport, a server name, and the address. For the server hosted at `https://code.claude.com/docs/mcp`, that looks like this:

```bash
claude mcp add --transport http claude-code-docs https://code.claude.com/docs/mcp
```

The piece that marks the server as URL-hosted is `--transport http`.